Mei is writing a small wrapper for her university lab's admin scripts, and she is deciding which arguments her "look up a spending cap" function should accept. Her first draft passed a user ID and a period to identify the cap.

The Claude API's beta Get Spend Limit endpoint identifies the record differently. It has exactly one path parameter, `spend_limit_id`, a string holding the ID of the spend limit to retrieve. A spend limit is a configured cap on metered spend for one scope and period. The ID goes at the end of the URL:

```
GET /v1/organizations/spend_limits/{spend_limit_id}
```

Her function needs that ID string as its argument. In the example response, the scope and period arrive as fields of the returned object.